Print-failure reports from a 3D-printing farm are explained by a Rust service that calls Claude Opus 4.6 on Amazon Bedrock's `bedrock-runtime` endpoint. AWS credentials are in place, yet requests come back with a 400 error. A likely cause is the API version: the latest Anthropic SDK sends `2026-10-21` by default, which models numbered 4.6 or lower don't support on Bedrock. In the Anthropic Rust SDK, those models require a default header on the client builder:

```rust
use anthropic::platforms::bedrock;

let client = bedrock::ClientBuilder::from_env()
    .region("us-west-2")
    .default_header("anthropic-version", "bedrock-2023-05-31")
    .build()?;
```

With this client, the service can call `global.anthropic.claude-opus-4-6-v1`. No keys appear in the code because `from_env()` relies on the default AWS credential providers, such as the `~/.aws/credentials` file or the `AWS_ACCESS_KEY_ID` and `AWS_SECRET_ACCESS_KEY` environment variables. The `.region("us-west-2")` call sets the AWS region.